**I built my tool definition in Go and tried passing `[]anthropic.ToolParam{addTool}` as `Tools`. What type does that field actually want?**

It wants a slice of `anthropic.ToolUnionParam`. In the Anthropic Go SDK for the Claude Messages API, a `ToolParam` (the struct holding your custom tool's name, description and input schema) has to be wrapped in that union before it goes into the request. Put a pointer to it in the `OfTool` field:

```go
// addTool is an anthropic.ToolParam
tools := []anthropic.ToolUnionParam{{OfTool: &addTool}}
```

Then set `Tools: tools` in `anthropic.MessageNewParams`. The same union also carries Anthropic-defined tools through their own `Of*` fields, such as `OfBashTool20250124`; `OfTool` is the one for a `ToolParam` you wrote.